An e-commerce team has a dashboard of Claude token counts per model, built on `GET /v1/organizations/analytics/usage`. Finance now asks for dollars, and the developer is about to multiply tokens by prices kept in a spreadsheet.

The Usage and Cost Analytics API (beta) already reports cost in USD through `GET /v1/organizations/analytics/cost`. This endpoint accepts the same filters, dimensions, and time buckets as `/usage`, so the existing query carries over. The ranking options differ: `order_by` takes `amount` (the default, cost after discounts and before credits), `list_amount` (cost at list prices), or `time`. A leftover token-based ordering has to be replaced with one of those. In the Python SDK:

```python
client = anthropic.Anthropic()

rows = client.beta.organization.analytics.cost.list(
    starting_at="2026-09-01T00:00:00Z",
    ending_at="2026-10-01T00:00:00Z",
    group_by=["model"],
    order_by="list_amount",
)

for row in rows:
    print(f"{row.group.model}: {row.cost.amount}")
```